**Prompt review: a sales report request for Claude.ai**

A sales analyst with HubSpot connected to Claude.ai drafted this prompt and asked a colleague for comments:

> Make me a sales report from HubSpot. Make it look good.

**Comment 1: the scope is missing.** With the CRM connected, Claude needs to be told the timeframe, the metrics and the segments to analyze. Add the audience and any particular questions the report should answer.

**Comment 2: "look good" gives little direction.** Ask for "professional design" or "sophisticated formatting", and specify visual hierarchy, strategic color accents and proper whitespace. You can go further by naming serif fonts, tight spacing or embedded PNG charts, and you can tell Claude to opt out of its default styles.

**Comment 3: ask for charts in the document.** Claude can produce charts and graphs from your numbers and embed them in the report, which keeps trends and comparisons in view without a second file.

**Comment 4: consider a spreadsheet too.** If you want charts you can edit, request a companion spreadsheet. Its editable charts and visualizations refer to the data in the document.

The revised prompt:

> I need a Q4 sales report for our exec team. Pull October through December from HubSpot. For Enterprise, Mid-Market and SMB, show revenue, number of deals and win rate. How long are sales cycles compared to Q3?
>
> Use professional design: clean serif fonts, tight spacing, proper text hierarchy, and embedded PNG charts that integrate into the layout instead of looking pasted in. Opt out of using your default styles. Also create a companion spreadsheet with editable charts.